**Platform shortlist for EFS at a company that signed a BAA**

*I'm comparing where to run Claude for our employees. We already have a BAA with Anthropic. Anything to cross off if EFS is the goal?*

Cross off two. For a company with a Business Associate Agreement (BAA) with Anthropic, Enterprise Frontier Safeguards (EFS) is not currently available on Amazon Bedrock or on Claude Models on Google Cloud (Google managed).

The BAA also doesn't loosen the rule on Claude Platform, where accepting the terms gives EFS access only to organizations that don't process protected health information (PHI). If your company has Legacy Zero Data Retention (ZDR) along with the BAA, use EFS in a new organization. EFS is a beta feature.